# Runbook: updating a customer-owned storage bucket built from an earlier setup file

**Applies to:** Enterprise Frontier Safeguards (beta) customer-owned storage on Google Cloud Storage, where a Terraform file from the Claude Console created your bucket.

**Trigger:** **Test setup** in the Console, or the Admin API's activate request, says the bucket comes from an earlier setup template.

## Procedure

1. Add any new Anthropic accounts in every place where you listed Anthropic's accounts.
2. Click **Finish setup**, enter your project's ID, and save the downloaded file over the old copy in your folder.
3. Run `terraform init`, followed by your apply command with its values unchanged.
4. Read the plan. If it fails, or would destroy or replace anything, answer `no` and contact your Anthropic account team.
5. Let 10 minutes pass, then click **Test setup** or send the activate request again.

## Fixes for apply failures

* **Mismatched values.** "Instance cannot be destroyed." and "organization_id differs from the value that Terraform's state keeps" both call for passing the first apply's values. If that first `organization_id` was itself wrong, change nothing and contact your account team.
* **Tainted grant.** A plan stating that a grant "is tainted, so must be replaced." must not be applied. For a grant that exists in Google Cloud, use `terraform untaint` with its address. For one that doesn't, use `terraform state rm` with its address, then apply again.
* **Refusals from Google Cloud.** Allow the accounts when a grant to an Anthropic account or to Cloud Storage is refused. Check your other policies when an organization policy rejects the key or the bucket. In a new project that refuses a grant or the bucket, wait 10 minutes. Apply again after each fix.
* **Other failures.** The general remedy is another apply from the same folder with the same values.